Three contractors are joining a wedding-planning app, and the lead engineer is drafting an onboarding checklist for its raw HTTP calls to the Claude API. She has seen five different headers across the codebase and wants to mark which ones are always needed and which depend on circumstances.

The always-needed group has three members: `Content-Type: application/json`, `x-api-key` with the API key, and `anthropic-version: 2026-10-21`.

The other two are conditional:

- `anthropic-beta` holds beta feature IDs. A request needs it when it uses a beta feature.
- `anthropic-workspace-id` holds a workspace ID of the form `wrkspc_...`. A request needs it when the API key is scoped to the whole organization. Admin API requests are the exception, since they refuse this header.

Her checklist therefore asks two questions for each new call: does it use a beta feature, and is the key organization-wide on a request that is not bound for the Admin API?